One line of Python can both launch a slow tool call and record it for later: `running[tool_use_id] = executor.submit(run_tests, package)`. The right side hands the slow `run_tests` function to background execution and yields a future. The left side files that future in a dict under the ID of Claude's tool call. In an async tool loop for the Claude Messages API, the `executor` in that line can be a `ThreadPoolExecutor` from the `concurrent.futures` module.